**Do I have to edit the Makefile every time I want a shorter session or a different setting in the Long-Horizon Coding Agent Demo?**

No. Anthropic's archived Long-Horizon Coding Agent Demo lets you set its variables in the `Makefile` or through the environment, and any of them can be overridden on the command line for a given launch. This example picks a project, caps the session at two hours and names the Bedrock model:

```bash
make launch PROJECT_NAME=myapp SESSION_DURATION_HOURS=2.0 DEFAULT_MODEL=us.anthropic.claude-opus-4-6-v1
```

The name `myapp` stands in for your own project. When you want to check which values are currently in effect, run `make show-config`, which prints all of them.